An IT administrator at a university, Farida, already operates a central sign-in system. A research group is deploying a protected Model Context Protocol (MCP) server over HTTP and asks her whether the login screen and token issuing have to live inside that new server.

They do not have to. In MCP authorization (specification version 2026-07-28), those duties belong to the authorization server, the component that interacts with the user when necessary and issues access tokens for use at the MCP server. It may be hosted together with the resource server, which is the role the MCP server plays, or it may be a separate entity.

Farida can therefore keep token issuing in a separate system, provided it meets MCP's requirements for authorization servers, such as implementing OAuth 2.1. How the authorization server is implemented internally is outside the scope of the MCP specification.